Thirty seconds is the window that self-hosted Claude Managed Agents (beta) uses when it counts active pollers for an environment: any worker that has polled in that period is included. Monitoring tools that must notice when workers go quiet should alert on this number. It appears in the work queue statistics as `workers_polling`, with the name `workersPolling` in Java and PHP and `WorkersPolling` in C# and Go.